**`CLAUDE_SDK_MCP_TOOL_SCHEMA_UNCONVERTIBLE` (TypeScript Claude Agent SDK)**

`CLAUDE_SDK_MCP_TOOL_SCHEMA_UNCONVERTIBLE` is the code of a Node.js process warning from the TypeScript Claude Agent SDK. It is emitted when an MCP (Model Context Protocol) server created with `createSdkMcpServer()` lists its tools and one tool's input schema can't be converted to JSON Schema. The server leaves that tool out of the list. Versions before v0.3.286 did not give this warning and failed the whole tool listing instead.